A self-hosted Claude Managed Agents server makes its connections to Model Context Protocol (MCP) servers, the services that give agents tools for other systems, from inside your network. As a result, agents can use internal tools with no MCP tunnel in place. To request access to self-hosted Claude Managed Agents, contact your Anthropic account team.